**Questions and answers: model support and model settings on the Claude Platform, July 2026**

*Which models did Dreams gain in July 2026?*
Dreams, which is a research preview feature, added Claude Fable 5 and Claude Sonnet 5 to its supported models on July 10, 2026. Support for Claude Opus 5 followed on August 1, 2026.

*Which models accept system messages in the middle of a conversation?*
The July 15, 2026 release note lists three models for mid-conversation system messages: Claude Fable 5, Claude Mythos 5 and Claude Opus 4.8. It corrects earlier availability notes.

*On which platforms does that apply, and is it gated by a header?*
The note names the Claude API, Claude in Amazon Bedrock, and Claude Models on Google Cloud (Google managed). Requests need no beta header for this feature.

*Is any model named in both July announcements?*
Claude Fable 5 is. It appears in the July 10 Dreams addition and in the July 15 list for mid-conversation system messages. Claude Sonnet 5 is named only in the first, while Claude Mythos 5 and Claude Opus 4.8 are named only in the second.

*Can I set effort for an agent in Claude Managed Agents?*
Yes, since July 22, 2026. The `effort` level is part of the agent's model configuration.

*Where does the `effort` value go?*
It goes inside the `model` object of the request that creates the agent. A developer defining a new agent therefore chooses the effort level in the same place where the rest of the model configuration is written.